The tool request is the second step of tool use, the four-step pattern through which Claude gets outside information from an application. Claude is the party acting in this step. It analyzes the question it was sent, decides that it needs additional information, and then asks for specific details about what data it needs. The developer's server fetches that data in the next step.